A product manager who codes a little wants to try AI help on her team's Wix app, but she is unsure how to phrase a request or how big one should be. She would like samples to copy.

The listing for the Wix plugin for Claude suggests six prompts to use on a Wix CLI app:

- "Create a dashboard page for managing customer orders"
- "Add a backend API endpoint for handling form submissions"
- "Build a site widget that displays a product carousel"
- "Add a service plugin for custom shipping rate calculations"
- "Set up a data collection for storing user reviews"
- "Create a dashboard modal for editing product details"

Each is one sentence naming a feature and its purpose. Asking Claude for a feature in this way activates the plugin's orchestrator skill automatically.